A support agent at an incident-response platform has two questions from the same customer. The customer closed the browser tab halfway through connecting to Anthropic and asks whether the link is used up. Then, after clicking the platform's button again, the customer asks whether the first link still works.

Both concern the Verification Portal enrollment link, which connects an end customer's user profile to its Anthropic organization. The link is not single-use: it can be opened repeatedly until its `expires_at` time, about an hour after creation. The closed tab costs nothing within that window.

Every Claude API call to `POST /v1/user_profiles/{id}/action_urls` produces a fresh link, which is also how an expired one is replaced. Earlier links are not cancelled by a newer one. The platform should therefore not treat generating another link as a way to revoke the first.